A firmware engineer named Tomasz keeps five clones of Azure DevOps repositories, and every one of them reaches the server over SSH. He asks Claude to run `git` in them during Claude Desktop chats and tasks, and he wants that to keep working next year.

SSH won't carry him through. In Claude for Government and Claude Desktop on third-party (3P), Git over SSH to Azure DevOps will stop working in chats and tasks, and the readiness date is January 4, 2027. The replacement is HTTPS, in two steps:

1. Set up HTTPS credentials for Azure DevOps.
2. Change the remote (the server address that a clone uses) to the repository's `https://` URL, in each of the five clones.

If his organization's list of allowed hosts allows the Azure DevOps SSH host, his administrator should also allow the HTTPS host, such as `dev.azure.com`.